**Keeping skills after choosing setting sources**

Personal skills in a Claude Agent SDK session depend on the `'user'` source, while project skills and those in directories added through `additionalDirectories` or `add_dirs` depend on `'project'`. Both sources load by default, so the values matter once you write an explicit `settingSources` list (`setting_sources` in Python): name each source whose skills you want to retain. For skills at one particular path, the `plugins` option is another way to load them.